**Q: I upgraded the Anthropic C# SDK to 12.48.0 for `url_sources`, but it's missing from my Managed Agents web fetch config. What did I get wrong?**

You need a newer release for Managed Agents. The Anthropic C# SDK added `url_sources` twice, in two places. Version 12.48.0 (2026-09-15) added it to the web fetch tool. The Managed Agents `web_fetch` tool config did not gain `url_sources` until version 12.54.0 (2026-10-07), so upgrade to 12.54.0 or later.

A third web fetch change from the same period is already in your version. Release 12.47.0 (2026-09-10) added `content_too_large` as an error code of the `web_fetch` tool. In order, the SDK gained the error code in 12.47.0, `url_sources` on the tool in 12.48.0, and `url_sources` for Managed Agents in 12.54.0.